**One project's traces stopped, the others kept flowing**

Marcus leads a mobile team whose workspace no longer shows up in the company's tracing tool, while neighboring teams are unaffected. He suspects someone edited the export's settings.

Anthropic's Compliance API feed (`GET /v1/compliance/activities`) logs `platform_telemetry_destination_updated` when the configuration of a telemetry destination, an endpoint registered to receive telemetry, is updated. This includes state changes and changes of workspace scope, whether the scope type changed (`"all"`, `"include"` or `"exclude"`) or the list changed through an update's `workspace_ids`.

To see which workspaces moved, Marcus reads further entries: workspaces an update took off or put on the list are also recorded as workspace_removed and workspace_added activities. Direction depends on the list type. With `"include"`, removal from the list stops the destination receiving that workspace's spans. With `"exclude"`, being added to the list stops them.